**Security warning: `claude -p` without `--bare`**

`claude -p`, Claude Code's non-interactive mode, runs project-supplied configuration when `--bare` is omitted. It executes the hooks defined in the project's `.claude/settings.json` and connects the MCP servers listed in the project's `.mcp.json`. This happens even in a folder that you have never trusted. The workspace trust dialog does not appear, and no prompt asks you to approve each MCP server.